**Q: Do I have to specify a region and project for self-hosted Claude Managed Agents, or does the server work them out from my cloud credentials?**

That depends on the provider. `inference.region` (`CMA_INFERENCE__REGION`) applies only to `bedrock` and `vertex`. With `vertex`, it names the location in Google Cloud's Agent Platform and is required. With `bedrock`, it names the AWS Region and is optional: without it, the server uses the Region that the AWS SDK's default chain finds.

`inference.project_id` (`CMA_INFERENCE__PROJECT_ID`) is for `vertex` alone and names the Google Cloud project in which calls are made. You can omit it only when the Google credential already names a project. Neither setting has a default value.